An IT technician at a logistics firm is building a slim laptop image for new analysts and is deciding which command-line tools to leave out. The analysts will use Claude Desktop to work on remote servers, and he wonders whether the app alone is enough.

It isn't. Every device that uses SSH remote sessions in Claude Desktop needs the OpenSSH client, specifically the `ssh` and `ssh-keygen` programs. For that client to make the connection, it must be OpenSSH 7.6 or later. Windows devices need a newer version than 7.6, so he should check the Windows requirement separately before shipping that image. Choosing the app's built-in SSH client doesn't remove the requirement, because Claude Desktop still runs the device's OpenSSH tools to evaluate SSH configuration, look up host keys, and run the session's terminal.